**Q: Any waiting period or other conditions before a new Ultra subscriber can claim Claude API credits?**

There is a 7-day wait. New subscribers to Claude Max, Ultra, or Team can claim the included API credits only after 7 days on an eligible plan. The plan must also be active and in good standing.

Subscribers who aren't eligible don't see API credits in their settings page on claude.ai at all, so a missing option can simply mean that a condition isn't met yet. If you've passed the 7 days, your plan is active and in good standing, and the API credits still don't appear, contact support.